Mastodon Posts Skills - Automations.app, a Claude marketplace plugin from Automations.app, names a broad set of Mastodon topics in its listing. The listing says its 12 Agent Skills cover organic fediverse posts, threads, instance rules, visibility, content warnings, alt text, hashtags, community calendars, polls, conversations, aggregate performance and moderation planning.